**Can I catch every rights-protected upload in Inference hooks by matching `reason: "encrypted"`?**

That rule has gaps. In a file frame's `sensitivity_labels`, type `unreadable` with reason `encrypted` means the file is encrypted or rights-protected, but not every such file gives this reason.

The other named `unreadable` reasons cover different problems with reading Microsoft Purview labels. `damaged` means the file is damaged. `legacy_binary` marks an older binary Office format where no label could be read; an old file with a readable label gives `found`. `too_large` says the label data, or the structure holding it, takes more than the read allows, which is unrelated to your organization's file size limit. `reason` can also be `null`. File checks are in beta, and Inference hooks are for Claude Enterprise organizations only.